**Making workflow-generated pull requests match your standards**

If pull requests and replies from the Claude Code GitHub Action should match your team's conventions, write those conventions down where Claude will read them. Suitable content includes the code style you expect, the criteria for reviews, rules specific to the project, and the patterns you prefer. The place for it is a file named `CLAUDE.md`, located in the root of the repository.